# Choosing a Skill in the Alteryx Plugin for Claude

Each skill in the Alteryx plugin for Claude is described in its marketplace listing with its own intended uses. The questions below match a request to the skill whose description fits it.

**Does the request depend on knowing what already exists?**
Pick `alteryx-asset-discovery`. This skill finds and verifies existing Alteryx assets and datasets, and its listing places that step before a solution is designed or built. Locating workflows, macros or data are the kinds of requests it is meant for.

**Does the request involve working on a workflow, macro or analytic app?**
That is the territory of `alteryx-designer`. According to its description, the skill can inspect, build, edit, run, repair and validate Alteryx workflows, macros and analytic apps. The artifacts it covers include `.yxmd`, `.yxmc` and `.yxwz` files. Data preparation and reconciliation are among its listed uses.

**Is the request a question about business data?**
Use `alteryx-insights`. It answers such questions through the Alteryx One Insights toolset, which is powered by Alteryx Auto Insights. The analyses it is meant for include totals, trends, changes between periods, goal variance and correlations.

| Request | Matching skill |
|---|---|
| Locate an existing macro | `alteryx-asset-discovery` |
| Repair a `.yxmd` artifact | `alteryx-designer` |
| Prepare or reconcile data | `alteryx-designer` |
| Analyze a change between two periods | `alteryx-insights` |
| Check variance against a goal | `alteryx-insights` |